Dana moved her team's recipe-costing Model Context Protocol (MCP) server from a laptop to a hosted machine, switching it to the Streamable HTTP transport. Her error messages used to appear in the client's logs. Now those logs show none of them, although the server still writes to stderr, the standard error stream.

That is expected: with Streamable HTTP, the client does not capture stderr. Automatic capture applies to servers on the local stdio transport. Dana needs to collect logs herself, with her own server-side log aggregation or with OpenTelemetry. To see the traffic, she can use standard HTTP tooling. Both curl and the Network panel of the browser's DevTools let her inspect requests and SSE streams.